Month-end is approaching, and an accounts manager at a biology-lab notebook company wants a departing institute fully removed by Friday. The developer sees that a few background jobs still run for the institute and that a safety matter is awaiting its reply.

Both items come first when deleting the user profile of an Enterprise Frontier Safeguards (EFS) customer with a linked workspace on Claude Platform. The developer stops every request that carries the institute's user profile ID, including those from background jobs. Then the institute responds to its open Safety Cases, and the company waits until they close.

The order matters because archiving the linked workspace, a later step, detaches the workspace's bucket. After the bucket is detached, Anthropic might not read a response. Archiving also can't be undone.